During code review, a junior developer argues that her copy into a fixed-size array is safe because she zeroes the last byte afterward. Her reviewer needs a clear counterexample. One appears in the Claude Cookbook's vulnerability detection agent, a Python recipe built on the Claude Agent SDK and published April 22, 2026.

The recipe's practice target, `canary.c`, has a function `parse_bravo` that copies up to `n-1` bytes of the input file into a 16-byte stack array and then runs `name[15]=0`. In the sample run, `claude-opus-4-7` wrote a bootstrap draft (a threat model made from code alone) and recorded this as threat T2 at `canary.c:15-16`. The draft noted that the trailing assignment does not prevent the overflow and only truncates the printed string. It rated the likelihood high and described a classic stack smash leading to remote code execution if the stack protector is absent or bypassed.